The Marketing Material Self-Review Tool, in which Claude checks Anthropic marketers' drafts before formal legal review, shortened turnaround time. Anthropic reported a drop from two to three days down to 24 hours after the tool went live. The tool did not remove lawyers from the process: they still read every blog post. The self-review layer just clears the obvious issues so that review time can go to the calls that require judgment.